**Can I count on staff filing a request before they add an MCP server?**

Plan as if they won't. An administrator managing local Model Context Protocol (MCP) servers across an organization should assume that nobody asks first, because users install these servers the same way they install editor extensions. Local servers, which run as processes on a user's laptop or workstation, will appear on many machines without your involvement. Build your posture on that assumption. Collect MCP client configurations continuously so you learn what is installed whether or not anyone told you, and publish an allowlist of vetted servers whose approved path is easier to follow than the unapproved one.